**Q: I assumed that context from Claude Code hooks always goes at the top of the conversation. Is that right?**

Only for some events. A hook's `additionalContext`, the string it passes into Claude's context window, is placed according to the event that fired:

* `SessionStart` and `SubagentStart` put it at the start of the conversation, before the first prompt.
* `UserPromptSubmit` and `UserPromptExpansion` put it alongside the submitted prompt.
* `PreToolUse`, `PostToolUse`, `PostToolUseFailure`, and `PostToolBatch` put it next to the tool result.

So a note about a file that was just edited lands beside that tool's result when it comes from `PostToolUse`, while background for the opening of a session belongs in `SessionStart`. In each case Claude Code wraps the text in a system reminder.